**Managing an in-app purchase backend from Claude Code**

A developer whose app runs its in-app purchases through RevenueCat can manage that backend from inside Claude Code, whether the app targets iOS, Android, or Web. The tool for this is the RevenueCat plugin, which supports all three of those platforms. Its entry in the Claude marketplace is found at claude.com/marketplace/plugins/revenuecat.